# Worked Example: Writing Skill Entries for the `container` Parameter

A finance team uses two Agent Skills with the Claude Messages API. One is Anthropic's `xlsx` Skill, and the other is a Skill the team uploaded itself. An Agent Skill is a folder of instructions, scripts and resources that extends what Claude can do. This example builds the entry for each one.

**Step 1: Start from the shared shape.** Skills go in a `skills` list inside the request's `container` parameter. Every entry needs `type` and `skill_id`. A third field, `version`, is optional and pins the Skill to one specific version.

**Step 2: Fill in the pre-built Skill.** Skills that Anthropic builds and maintains take the type `anthropic` and a short name as their ID: `pptx`, `xlsx`, `docx` or `pdf`. All users can call them.

```json
{"type": "anthropic", "skill_id": "xlsx", "version": "latest"}
```

**Step 3: Fill in the team's Skill.** An uploaded Skill takes the type `custom` and an ID that is generated for it. It is managed through the Skills API and is private to the team's workspace. The identifiers below show the format.

```json
{"type": "custom", "skill_id": "skill_01AbCdEfGhIjKlMnOpQrStUv", "version": "skver_01AbCdEfGhIjKlMnOpQrStUv"}
```

**Step 4: Check the version values.** The two kinds write versions differently. An Anthropic Skill is pinned with a date-based value such as `20251013`, while a custom Skill is pinned with a version ID such as `skver_01AbCdEfGhIjKlMnOpQrStUv`. The value `latest` is valid for either kind.

**Step 5: Count the entries.** One request can carry at most 20 Skills. The request also needs the code execution tool in its `tools` array, because Skills run in that tool's environment.